Every `span.outcome_evaluation_end` event in Claude Managed Agents (beta) includes a `result`, and that value controls what the session does next. The event belongs to an outcome, a task that a separate grader scores against a rubric. `result` takes one of five values. `needs_revision` starts another iteration. `satisfied` and `failed` send the session to `idle`. `max_iterations_reached` stops grading, allows a possible final revision and then idles. `interrupted` appears when a `user.interrupt` arrived while the outcome was active, except for an interrupt sent during a session budget pause, which is ignored.